# Design note: moving a 400-document audit from subagents to a dynamic workflow

**Context.** A team uses the Claude Agent SDK to audit documents. The current design uses subagents: a lead agent spawns workers and gives each one a document. It served well for four documents, and the new batch has four hundred.

**Problem 1: completeness is not guaranteed.** In the subagent pattern Claude is the orchestrator and picks what to delegate one turn at a time. Nothing guarantees that every document gets delegated, that the results get combined at the end, or that any finding gets verified.

**Problem 2: results pile up in one place.** Each worker's output lands back in the lead agent's context. Four delegations fit there comfortably; four hundred do not.

**Problem 3: the plan is fragile.** It exists only in Claude's context, so an interrupted run starts the work again from scratch.

**Options by scale.** A single agent is bounded by one context window. Subagents extend that to a few delegated tasks per turn. A dynamic workflow, a script that the Claude Code runtime (v2.1.154 or later) executes, reaches dozens to hundreds of agents per run. The runtime keeps up to 16 agents running concurrently, fewer on machines with limited CPU cores, queues the excess work, and caps a run at 1,000 agents.

**Decision.** A workflow is the right choice in any of three situations: the task is larger than one context window, verification should be enforced by structure, or the orchestration deserves to be kept. The audit meets all three, since the batch outgrows a context window, each finding needs a checking pass, and the team expects to run the same audit again. The accepted trade-off is higher token use.